Before touching the provider or the `streaming` setting, an operator who wants a self-hosted Claude Managed Agents server to stop streaming has work to do on the model gateway and its proxies. Their read timeouts need to go up first, since long replies can fail without streaming when those timeouts are too short. The value to match is the server's `limits.model_call_timeout`, 20 minutes by default.